An agency lead named Olu has three client sites: one in Vue, one in Angular and one in plain JavaScript. Each client wants video calls with its own look and set of features, and Olu would like one library for all three.

The `ui-toolkit/web` skill in the partner-built Zoom plugin (anthropics/knowledge-work-plugins repository) describes the Zoom Video SDK UI Toolkit, a prebuilt web video interface, as framework agnostic. It lists React, Vue, Angular, Next.js and vanilla JS as working with it, which covers Olu's three sites.

The skill also calls the toolkit highly customizable: developers choose which features to enable and can customize themes. Chat, screen share, settings and virtual backgrounds are built in. In the skill's examples, enabled features are named in the session config:

```javascript
features: ["video", "audio", "share", "chat", "users", "settings"],
```